`fallbacks` and `Anthropic::BetaRefusalFallbackMiddleware` are the two routes to refusal fallback (trying another model after a refusal) in the Anthropic Ruby SDK. The `fallbacks` request parameter is the server-side route, a beta feature for providers that support it. The middleware is the route for providers without server-side support, and there the SDK performs the retry. Requests that rely on the middleware leave `fallbacks` out.

```ruby
# Provider with server-side support, on the beta messages call:
#   fallbacks: [{model: "claude-opus-4-8"}]

# Provider without it (provider_model_id is that provider's model ID):
client = Anthropic::Client.new(
  middleware: [Anthropic::BetaRefusalFallbackMiddleware.new([{model: provider_model_id}])]
)
```